**Tool definition pinning in MCP clients**

Tool definition pinning is a behavior of some Model Context Protocol (MCP) clients. The client records a server's tool definitions, meaning its tool names and descriptions, when you first approve the server, and it asks you again if they change. The protocol does not require clients to do this, so not every client does. Since a server can alter its definitions after approval, pinning is a property worth choosing a client for.